Traffic stays put until Anthropic says yes. A company serving its own customers through Claude Platform may have been told by Anthropic that those customers must request zero data retention (ZDR) on Covered Models from Anthropic themselves. In that case the company hands out enrollment links, waits through a review that can run several weeks per applicant, and shifts a customer's requests only after that customer is approved. This is the route of letting end customers apply for ZDR.